**The Managed Agents read limit and following a run**

The read limit for Managed Agents endpoints covers a client's requests to retrieve or list a session, its threads, and their events. In Claude Managed Agents (beta), this matters for workflow runs, the background executions of agent-written programs that run many agents in threads. Polling those endpoints to track a run counts toward the organization's existing read limit. Follow the run on the session's event stream instead.